The `memory_store` entry in a dream's `inputs` identifies the store that the job verifies, deduplicates and reorganizes. A dream is the Claude Managed Agents job, in research preview on the Claude API, that curates agent memory from past sessions, and the store it receives has to exist beforehand. When a developer holds nothing but session transcripts, the fix is to create an empty memory store first and supply its ID. The Python form of the entry:

```python
{"type": "memory_store", "memory_store_id": store_id}
```